**Decision guide: configure a built-in tool or write a custom one in Claude Managed Agents?**

Claude Managed Agents (beta) offers built-in tools through `agent_toolset_20260401` and lets you add custom tools that your own code runs. Match the need to the setting.

**The agent should reach only certain websites, fetch less content, or get localized search results.** Configure the built-in web tools. In the toolset's `configs` array, the `web_search` and `web_fetch` entries accept domain lists, a cap on fetched content, and a search location. Neither tool is available on Amazon Bedrock.

**You are writing those `configs` entries in an SDK with typed values.** Build each entry from the member type for its tool. The element type of `configs` (`Configs` in C# and Go) is a union containing one member per built-in tool, discriminated by `type`.

**You wonder whether `type` must be sent.** It is optional on a config entry because the server infers it from `name`, though responses always contain it. Entries limited to `name`, `enabled`, and `permission_policy` pass either way, and the SDK typing leaves the serialized JSON unchanged.

**The agent needs an operation of yours, and each call should be checked by the server.** Define a custom tool, give it a `permission_policy` of `{"type": "auto"}`, and have your application execute only the calls that are allowed.

**The tools come from an MCP server inside your network, and sessions use a self-hosted sandbox.** Wrap the server in custom tools and let the environment worker serve them from the sandbox.